**Where refused tool calls show up in Claude Code hooks**

A tool call that Claude Code refuses before it runs leaves no log entry from a managed `PostToolUse` hook as of version 2.1.328, because that hook stopped firing for such calls. It cannot rewrite, block or stop anything at that point either. Most of these refused calls, though not all, do reach another hook, where nothing marks them as refused. That hook is `PostToolBatch`.